Three variants of Claude Code's `The response above may be incomplete.` notice name a server, connection or sleep failure. `Server error mid-response` means an overloaded or 5xx error occurred mid-stream; it requires v2.1.199 or later, and earlier versions discarded the partial output and reported the whole turn as an error. `Connection lost mid-response` means the connection dropped, or a proxy or gateway ended the response body cleanly before the response finished. `Your computer went to sleep mid-response` means the computer slept during streaming, and on wake Claude Code treats the connection as broken.